**Deleting rejected fields one at a time at a bakery**

A wholesale bakery's agent keys morning orders into an old desktop program. The developer upgraded its Claude computer use tool by changing the version string, got an error, deleted the screen width, and got the error again.

The `computer_toolset_20260801` entry rejects five parameters that belong to earlier versions of the computer use tool: `name`, `display_width_px`, `display_height_px`, `display_number` and `enable_zoom`. Any single one left in place makes the Claude API return an `invalid_request_error`, so trimming them one by one keeps failing until the last is gone. Strip all five in one edit, which can leave just this in `tools`:

```json
{ "type": "computer_toolset_20260801" }
```

Zoom survives the cleanup. It is now a member tool, one of the toolset's 17 actions, and it is switched on or off through `configs`.